Kwame is a platform engineer at a consultancy. He is scripting the life of each client project's separate area in the company's Claude organization: set it up at kickoff, look it up, change it, and retire it when the project ends.

The Claude API's beta Organization endpoints call these areas workspaces and offer five calls for them:

```
GET  /v1/organizations/workspaces                          List Workspaces
POST /v1/organizations/workspaces                          Create Workspace
GET  /v1/organizations/workspaces/{workspace_id}           Get Workspace
POST /v1/organizations/workspaces/{workspace_id}           Update Workspace
POST /v1/organizations/workspaces/{workspace_id}/archive   Archive Workspace
```

His kickoff script sends `POST` to the collection path to create a workspace, and `GET` on that same path lists them. Reading or changing one workspace uses the path with its ID, with `GET` to fetch and `POST` to update. At project end, Kwame's script archives the workspace with a `POST` to the `/archive` path.